Before tuning a Claude API workload for speed, ask whether anyone is waiting on its results. If nobody is, latency optimization, the workflow that shortens time per completed task, doesn't apply. The better direction for that workload is cost: use the cost optimization workflow, named `cost-optimize`, and look at Batch Processing.